**Q: Where does `disable_parallel_tool_use` go? I tried it as a top-level argument to `client.messages.create`.**

It belongs inside `tool_choice`. A Claude response can call several tools at once, which is called parallel tool use, and this setting asks for at most one tool call in each turn. In the Python SDK, with `tools` and `messages` already defined:

```python
response = client.messages.create(
    model="claude-opus-5-6",
    max_tokens=1024,
    tools=tools,
    tool_choice={"type": "auto", "disable_parallel_tool_use": True},
    messages=messages,
)
```

With `"type": "auto"`, Claude still determines whether to call a tool or respond directly, so "at most one" includes a turn with no call. Without the setting, your code should expect that a Messages API response may contain more than one `tool_use` block.